**I wrote a generic helper that calls `.update()` on Claude Tag bundle credentials, domains and targets, since they're all the same shape. Any reason that would break?**

It breaks on targets, because the three resources aren't identical. In the Anthropic Python SDK, the beta resource `client.beta.organization.claude_tag.bundles.targets` has four methods: `create`, `retrieve`, `list` and `delete`. An `update` method isn't among them.

The bundle `credentials` and `domains` resources are the ones that include `update`, alongside those same four methods. Your helper can keep calling `.update()` for credentials and domains, but it needs to exclude `targets`, where only creating, reading, listing and deleting are available.